In a single week, an associate dean must draft a new attendance policy, write welcome messages for incoming staff, review a stack of transcripts and start next year's budget. Colleagues in other departments have similar lists.

Anthropic says Claude helps university administrative teams with exactly these kinds of work: drafting policy and onboarding communications, reviewing transcripts, and building budgets. One of its sample prompts shows how such a request can look: "Create a budget narrative explaining why we need three new positions in the data science department. Audience is the provost's office."

As for the other departments, Anthropic states that institutions can deploy Claude across departments with the security and compliance controls they need.